Jamal juggles a business diploma, weekend shifts at a warehouse and a volunteer commitment. Last term he also lost marks by misreading what a marketing assignment asked for. His system so far is a crowded whiteboard.

Claude Academy's AI Fluency for Students course suggests two planning instructions for an AI learning partner, that is, Claude or another assistant configured as a study buddy. For general planning: "Gather information from me about my various commitments so I can effectively plan out coursework and other activities I need to complete/attend". For a specific assignment: "Help me test my understanding of this assignment brief so I am sure I understand what is expected of me". With the first, Jamal lays out classes, shifts and volunteering so he can plan. With the second, he shares the brief and has his reading of it tested.